Wen has her casebook open but would rather type just the name of tomorrow's case than copy in several pages. The choice affects how far she can trust the practice questions. The cold-call-prep skill of the Law Student plugin in anthropics/claude-for-legal, which predicts what a professor may ask in class, ties its confidence to the input. Given case text or casebook excerpts, Claude predicts questions from the actual text and treats them as confident. Given only a case name, Claude works from what it knows about the case and is told to mark any question that depends on details it isn't sure of with this flag:

```
[UNCERTAIN]
```

In that situation the skill also has Claude strongly recommend that she paste the case or casebook treatment first.